**`SubagentStopHookInput` (Claude Agent SDK, Python)**

`SubagentStopHookInput` is the `TypedDict` in the `claude-agent-sdk` package that describes what a hook callback receives for a `SubagentStop` event. It inherits from `BaseHookInput`, the set of fields common to all hook inputs (such as `session_id`, `transcript_path` and `cwd`), and adds five required keys. `agent_id` uniquely identifies the subagent, `agent_type` gives its type, and `agent_transcript_path` points to the subagent's transcript file.

```python
class SubagentStopHookInput(BaseHookInput):
    hook_event_name: Literal["SubagentStop"]
    stop_hook_active: bool
    agent_id: str
    agent_transcript_path: str
    agent_type: str
    last_assistant_message: NotRequired[str]
    background_tasks: NotRequired[list[BackgroundTaskSummary]]
    session_crons: NotRequired[list[SessionCronSummary]]
```